Plaid Link conversion insights, usage metrics and Item diagnostics are the three kinds of information that developer-built agents can fetch using the Anthropic API, as one plugin listing in the Claude marketplace describes it. The plugin in question is Plaid Developer Tools. Its claude.com listing presents it as a way for developers to build such agents, under the stated aim of monitoring, debugging and optimizing a Plaid integration.